**Q: Modern-only MCP client, stdio transport, users might point it at an old server. How do I make that fail cleanly?**

Send `server/discover` as the first request. Under Model Context Protocol revision `2026-07-28`, a modern client (one using per-request `_meta` instead of a handshake) cannot work with a legacy server (`2025-11-25` or earlier, based on `initialize`). Without a probe the failure is unpredictable: the legacy server might return an implementation-defined error, say nothing, or process an era-ambiguous method under legacy semantics. For that reason, clients on stdio SHOULD open with `server/discover` so that the failure is deterministic. Your client then surfaces an actionable error to the user. The probe doesn't make the pairing work; it makes the mismatch show up reliably.